**Package cleanup in Claude Science SSH chats**

Package cleanup frees disk space on a machine connected to Claude Science over SSH when chats there don't share package environments. Starting a chat can delete the Python and R packages of inactive chats, while your work files stay. Return to one of those chats and Claude reinstalls its packages, except any that were added with shell commands. A program you left running with those packages, such as one in `tmux`, can break. Before starting a long-running program, ask Claude to create a separate environment for it.